**System message event (Managed Agents on Amazon Bedrock, beta)**

A system message event, sent through Send Events to a Managed Agents session on Amazon Bedrock, supplies privileged context for the turn it accompanies and for all subsequent turns. It is appended to the session's system context as a `role: "system"` turn and does not replace the top-level system prompt. A request can hold at most one. It must be the final event and must immediately follow the `user.message`, `user.tool_result` or `user.custom_tool_result` it accompanies. Only models that accept mid-conversation system messages support it.